**What to return when the person continues too early**

Suppose a remote Model Context Protocol (MCP) server sends Claude a link elicitation, a request for the person to open a page in their browser, and the person continues before finishing there. Claude repeats the tool call. Repeating the link request in reply would show the person exactly what they saw before and tell them nothing about why. On specification version 2026-07-28, the server should instead describe the missing step in a tool error, meaning a result that contains:

```
isError: true
```